**When compaction itself breaks in Claude Code**

An authentication failure or an unavailable model can stop Claude Code's automatic compaction partway through a turn whose conversation is too large for the context window. Running `/compact` by hand does not get around it, since the command hits the identical problem. The underlying error has to be fixed before anything else. Claude Code v2.1.229 and later identify that error for you, whereas older versions displayed a bare `Prompt is too long`. Look for the cause after the separator in `Prompt is too long · automatic compaction failed: <the underlying error>`.